A machine learning engineer maintains a build image with the Anthropic CLI (`ant`) pinned to an old version. Her colleagues want to compare several recent Claude models from the terminal, and she needs to choose a version recent enough to cover all of them.

The releases added the models in this order:

- `claude-opus-5` in version 1.21.0 (2026-07-24)
- `claude-opus-5-5` in version 1.35.0 (2026-09-22)
- `claude-sonnet-5-5` in version 1.36.0 (2026-09-28)
- `claude-haiku-5-5` in version 1.39.0 (2026-10-07)

Pinning the image to 1.39.0 or later includes all four. Version 1.39.0 also added lifecycle stage fields and a lifecycle stage filter to `/v1/models`, the models endpoint. She had been tracking each model's status in a wiki page, and with that release she can read a model's stage from the endpoint and narrow the results by stage.